# True or false: replacing the CA of a Claude Enterprise MCP tunnel

Each statement concerns moving a running MCP tunnel to a new certificate authority (CA).

**"One procedure covers every install."** False. There are three, chosen by what was supplied at deployment. With no certificate, use "Replace the CA that setup created". With a CA and its key, use "Replace your own CA". With a server certificate, use "Replace the CA of your server certificate".

**"A Kustomize install has no choice to make."** True. Like every `kubectl apply` install, it takes the server-certificate procedure and follows the Helm steps.

**"Finishing the day before expiry is always soon enough."** False. The expiry date is the deadline for most installs, but operators who supplied a CA together with its key must be done more than 90 days earlier.

**"A revoked CA needs a separate, fourth procedure."** False. The procedure for what was supplied is used, minus the step that revokes the old CA. A leaked connect token is handled first by deploying the new token.

**"After a revoked CA is replaced, the setup token can be forgotten."** False. When the procedure used a setup token, an Owner still revokes it, and Helm installs also delete the `tunnel-setup` Secret.

**"When two installs fill the two-CA limit, either can be removed."** False. Remove the one whose CA expired or expires first, and remove any hosts added to it beforehand.

**"The removed install can come straight back."** Only sometimes. If the remaining CA needs no replacement, add the install again and stop. Otherwise its return waits until the procedure's final step is finished, because a new CA would take the room that the procedure depends on.